A warehouse-inventory assistant calls Claude through Amazon Bedrock's Converse interface. The team wants unfinished turns to carry on from where they stopped, and asks whether their current setup supports it.

Resumable Messages is the Claude Platform feature that resumes a turn with a token, and its beta header is `resumption-2026-10-08`. It is in beta everywhere it is offered:

- Claude API
- Amazon Bedrock, except in AWS GovCloud
- Amazon Bedrock (bedrock-runtime), through InvokeModel only and not Converse, and except in AWS GovCloud
- Claude Platform on AWS
- Claude Models on Google Cloud, both Anthropic managed and Google managed
- Microsoft Foundry

For this team the bedrock-runtime condition decides the matter. Converse doesn't offer Resumable Messages, so the assistant has to send these requests through InvokeModel, outside AWS GovCloud, or move them to another platform on the list.